**Worked example: bringing a second Microsoft Entra tenant to the Claude API**

A team already calls the Claude API from Azure Kubernetes Service (AKS) pods in its production tenant through Workload Identity Federation, where a workload trades an Entra-issued token for a short-lived Anthropic access token. A staging cluster now appears in a different Entra tenant. The production federation issuer, the record that tells Anthropic which token issuer to trust, cannot be reused, because every Entra tenant that is federated needs an issuer record of its own.

An engineer opens the Workload identity page in the Claude Console (`platform.claude.com/keys/workload-identity`), clicks **Connect workload**, and picks the **Microsoft Entra** tile. From there the wizard creates three resources: the issuer, a service account, and a federation rule. The Admin API accepts the same values.

One control needs changing. The **Token issuer** selector starts on v1, a default that serves tenants whose existing registrations emit v1.0 tokens. The staging tenant's audience registration emits v2.0 tokens, so the engineer selects **v2.0 (login.microsoftonline.com)**. The resulting issuer is:

```json
{
  "name": "azure-staging-tenant",
  "issuer_url": "https://login.microsoftonline.com/<TENANT_ID>/v2.0",
  "jwks": { "type": "discovery" },
  "max_jwt_lifetime_seconds": 7500
}
```

Discovery mode is the right `jwks` setting because Entra publishes an OIDC discovery document at the tenant-specific issuer URL.

The wizard filled in `7500`, a little over 2 hours. Pods using Entra Workload Identity receive `client_credentials` tokens, which live 60 to 90 minutes by default, so the value fits. The engineer still decodes a sample token before finishing, since a tenant token-lifetime policy or Continuous Access Evaluation (CAE) can extend the lifetime past 7,500 seconds.